An account executive has four customer calls tomorrow. Tonight he needs to learn about each company, plan what to say, see where his open deals stand, and write up notes for the customer records system that his manager reads. He would like Claude's help with that sales work.

The Salesforce in Claude plugin is meant for sellers in his position. Anthropic announced it as a new plugin under the title "Bringing Salesforce into Claude." It covers four tasks: researching companies, preparing for calls, reviewing pipeline, and drafting CRM updates. His evening maps onto that list directly. Learning about each customer is the company research, planning the conversations is the call prep, checking open deals is the pipeline review, and his notes for the records system are the CRM updates, which the plugin lets him draft.